A regulatory affairs specialist has let the drafting run while she was in a meeting, and she wants a quick way to see what was produced and what to do now. She is using the clinical-trial-protocol skill from the anthropics/healthcare repository, and it has just finished Step 2, the Protocol Foundation.

At the end of that step, the skill tells Claude to display a concise summary. It gives the intervention name, the protocol version and date, and the Step 2 completion status. It confirms the title page and completed Sections 1-6, reports the foundation file along with its size, and includes a DRAFT disclaimer. It also states two next steps: review the protocol foundation, then continue to Step 3 for intervention details, which cover Sections 7-8. Her first task is therefore to read `waypoints/02_protocol_foundation.md`.